**How to create a user profile with the Claude API**

A user profile represents one end customer: a person or company that uses Claude through your product. Create it once per end customer.

1. **Call the endpoint.** Send a `POST /v1/user_profiles` request.

2. **Choose how much to send.** All fields are optional, and nothing that identifies the end customer is required. The smallest valid body is an empty JSON object:

```json
{}
```

   To attach details, use `external_user_details` and `metadata`:

```json
{
  "external_user_details": {
    "entity_type": "individual",
    "country": "ES",
    "reference_id": "user-4821",
    "onboarded_at": "2026-03-15T10:00:00Z",
    "account_status": "active",
    "email_hash": "8fac453d04351152e705c17d1ce2a0f079400e2a0edf662e97d803427fd608c9"
  },
  "metadata": {
    "plan": "pro"
  }
}
```

3. **Note the type you get.** Neither body above sets `access_type`. Leaving it out produces an `application` user profile, which is the type for end customers who use your product.

4. **Keep the returned ID.** Both requests return the user profile along with its ID, which has the prefix `uprof_`. Anthropic assigns this ID, and it is opaque: the country, reference ID and other values you sent are not contained in it.

5. **Send the ID every time.** Each request that you make for this end customer should carry the same ID, so that Anthropic can tell those requests apart from your own and from other customers'.